On Claude Platform, the support level of classifier refusals is "always on" for two APIs: the Messages API and Managed Agents. A classifier refusal is the response returned when a safety classifier, a check on requests and responses, declines a request. Release status is a separate matter from being always on. On the Claude API, the Messages API has the status Available, while Managed Agents has the status Beta. Each of the two APIs covers only select models, and the lists differ.